**Q: We keep our contracts in iManage. I assume Renewal Watcher from claude-for-legal is a finished Ironclad product, so it's no use to us?**

That assumption is mistaken on both counts. The README for the Renewal Watcher managed-agent template in anthropics/claude-for-legal calls it a "cookbook, not a product." It assumes Ironclad as the CLM (contract lifecycle management system) of record only because the paired plugin, commercial-legal, assumes it. Teams on Agiloft, Ironclad alternatives, iManage or a Google Drive of signed PDFs are told to swap the MCP (Model Context Protocol) endpoint accordingly. The directory is the Managed Agent cookbook for `POST /v1/agents`, and it shares its source with the `renewal-watcher` Claude Code agent and the `renewal-tracker` skill.